To get Claude working on a repository's pull requests and issues through the direct Anthropic API, three things have to be put in place, and the person doing it must have admin rights on that repository. First comes the GitHub app found at https://github.com/apps/claude. Second, credentials go into the repository's secrets. Third, a copy of `examples/claude.yml` is placed under `.github/workflows/`. These steps make up the manual setup of Claude Code Action, published as `anthropics/claude-code-action`.